Claude Code lets Jess Yan, product manager for Claude Managed Agents, test API designs by building on them. She says she can sketch an agent against pre-production versions of the Managed Agents API specs and be running a real prototype end-to-end within an afternoon. Her reason for working this way, given in "Product development in the agentic era," is that "A spec that reads elegantly in a doc can fall apart the first time you try to build against it."